**Turning off hipaa-default in Claude Code**

`hipaa-default` is the Claude Code mod, a plugin built on a hooks module, that serves organizations under HIPAA. It is turned off by one entry under `enabledPlugins` in managed settings:

```json
"cc-plugin-hipaa-default@builtin": false
```

The entry has this effect only in managed settings. No other settings file turns the mod off, and the `/plugin disable` command does not turn it off either.